Stored reorder points, the stock levels meant to trigger a new order, are frequently years out of date, so they inform a calculation without deciding it, and showing the owner where a computed figure differs from the saved one has value. That is the stance the inventory-planner skill in Anthropic's Small Business plugin takes on NetSuite, its ERP route for the top end. Besides reorder points set earlier by someone, NetSuite item records hold cost, lead time and preferred vendor.